**When a Claude Enterprise team is ready to decide settings**

Two kinds of gap hold up settings decisions in a Claude Enterprise deployment: a hard block that is still missing, such as enforced single sign-on, the provisioning app or domain claiming, and a groundwork item that nobody owns. The ownership rule also covers the group naming convention and the billing owner, which do not block setup. Teams find these gaps by noting a status and a responsible person for all six items in the prerequisite check.